During code review, Hannah compares three shell scripts that a colleague wrote to retire agent threads on different clouds. Two contain a header line that the third lacks, and she flags it as a probable copy-paste slip.

The scripts match Anthropic's examples for Archive Session Thread, the Managed Agents beta call `POST /v1/sessions/{session_id}/threads/{thread_id}/archive`. The request has no body on any platform. The curl examples for the Claude API (`api.anthropic.com`) and for Google Cloud (Anthropic managed, `claude.googleapis.com`) state the empty body explicitly:

```bash
-H 'Content-Length: 0'
```

The example for Claude Platform on AWS (`aws-external-anthropic.$AWS_REGION.api.aws`), which signs the request with SigV4, does not include that header. Hannah can approve the change as written: the line belongs in the Claude API and Google Cloud scripts, and its absence from the AWS script follows the published example.